`allowAgentAnnotation` and `allowCustomerAnnotation` are settings of the Zoom Cobrowse SDK that turn on its annotation tools, meaning tools for drawing on the screen during a cobrowse session. Setting the first to `true` lets the agent draw, and setting the second to `true` lets the customer draw. They can be enabled for either role or for both, and they belong in the settings object passed to `ZoomCobrowseSDK.init`. The Zoom plugin's get-started guide shows both switched on:

```javascript
const settings = {
  allowAgentAnnotation: true,      // Agent can draw
  allowCustomerAnnotation: true    // Customer can draw
};
```